`SetBold(start, end)` and `SetItalic(start, end)` are `IChatMsgInfoBuilder` methods that style part of a chat message by character position. The Zoom plugin's Windows Meeting SDK chat example, in Anthropic's knowledge-work-plugins repository, calls them after `SetContent` and before `Build()`. Its comments describe positions as 0-indexed, and the end argument is one past the last styled position: `SetBold(14, 18)` is annotated as positions 14-17 and `SetItalic(32, 38)` as positions 32-37.

```cpp
const wchar_t* content = L"Hello, this is BOLD and this is italic";
builder->SetContent(content);
builder->SetReceiver(0);
builder->SetMessageType(SDKChatMessageType_To_All);

// Apply bold to "BOLD" (positions 14-17, 0-indexed)
builder->SetBold(14, 18);

// Apply italic to "italic" (positions 32-37)
builder->SetItalic(32, 38);

IChatMsgInfo* msgInfo = builder->Build();
```